**Review notes: a document question-and-answer app on the Anthropic TypeScript SDK v1**

The app under review uses `@anthropic-ai/sdk` 1.0.0, which sends Claude API version `2026-10-21`. Each finding concerns content attached to the wrong message role.

**1. Uploaded files are attached to an assistant turn.** A `document` block placed directly in an `assistant` message returns a 400 error. Move it into a `user` message. The web fetch tool results that Claude returned can stay in the history, because a document nested inside another block is accepted.

**2. Quoted answers keep their citations.** When a user quotes an earlier reply, the app copies the whole `text` block into the new `user` message. A non-empty `citations` array there causes a 400 error, and the same holds for text inside `search_result` blocks. Strip `citations` from those copies. Claude's original reply may keep its citations in the `assistant` message, and `"citations": {"enabled": true}` on documents and search results is still allowed.

**3. An image sits in a system message.** This no longer compiles. System `content` is limited to a string or text blocks, with `tool_addition` and `tool_removal` blocks added in `beta`.

**4. A helper swaps content on any message.**

```typescript
// Submitted
const copy: Anthropic.MessageParam = { ...message, content: blocks };

// Requested
const copy: Anthropic.MessageParam =
  message.role === "system" ? message : { ...message, content: blocks };
```

`MessageParam` is now a union with one type per role, so `role` has to be checked before blocks are replaced or added. Check it before reading `clear_at` or `output_config` as well, since in `beta` only the system type has them.

**No change needed:** literals such as `{ role: "user", content: "Hello, Claude" }`.